**I need reproducible runs. Can I make sure every Claude Managed Agents session gets the same revision of our repo's skills?**

Use the `checkout` setting of the `github_repository` resource, the resource that mounts your repository on a cloud-sandbox session. `checkout` names a branch or a commit, and the session loads `.claude/skills` from whatever repository state is checked out when it starts. Pointing it at a specific commit gives each new session that commit's skills. Pointing it at a branch gives a session the skills on that branch at its start time. If you leave `checkout` unset, the repository's default branch is used, so sessions started on different days can see different skills as the branch moves. In every case the scan runs once, at session start.